**Q: I'm trying to build the URL for account-wide outbound calling settings in the Zoom Phone API. Where does the account ID go?**

A: It doesn't go in the path. The account-level outbound calling endpoints carry no ID in their prefix and start directly with `/phone/outbound_calling`. The path `/phone/outbound_calling/countries_regions` serves `GetAccountOutboundCallingCountriesAndRegions` (GET) and `UpdateAccountOutboundCallingCountriesOrRegions` (PATCH). The path `/phone/outbound_calling/exception_rules` serves `listAccountOutboundCallingExceptionRule` (GET) and `AddAccountOutboundCallingExceptionRule` (POST). The path `/phone/outbound_calling/exception_rules/{exceptionRuleId}` serves `deleteAccountOutboundCallingExceptionRule` (DELETE) and `UpdateAccountOutboundCallingExceptionRule` (PATCH), and there the only ID is the rule's own. All six are listed in the Zoom Phone endpoint inventory of the Zoom plugin in Anthropic's knowledge-work-plugins repository.